Running a four-person landscaping company, Darnell has a finished offer letter on his screen and wonders whether he can simply send it tonight. The letter came from the offer letter template in the job-post-builder skill of Anthropic's Small Business plugin, and that template says it is not ready for use without a lawyer's review.

A legal reminder at the top states: "This template requires review by qualified legal counsel before use. Employment law varies by jurisdiction." A second warning at the bottom repeats that it requires legal review before use in any employment context, and adds that compensation ranges, equity terms and at-will provisions vary by jurisdiction. At-will provisions are the clauses letting either party end the employment at any time. Darnell's next step is to have qualified legal counsel review the letter before it goes to the candidate.